Support staff at a microscope manufacturer spot a pattern: most declined questions to their help bot get picked up by a backup model, but certain kinds of question come back refused. The bot relies on the Claude API's server-side fallback to retry refused requests on another model, and the refusal's category, found in `stop_details.category`, can explain the gap in two separate ways.

First, server-side fallback excludes some categories outright. It never retries those.

Second, when server-side fallback is set to `"default"`, some categories have no recommended model, so default routing has nowhere to send the request.

The team should read the category on each refusal and check how server-side fallback is set. A manual retry on another model is the next move only if the category allows it.